Claude Fable 5.2 (`claude-fable-5-2`) replaces Claude Fable 5.1 as the current Fable and costs less. Input is $8 and output is $40 per MTok (million tokens). Reading from the prompt cache costs $0.20/MTok, which is 0.025x the input price; cache read prices differ by model, so this figure belongs to Claude Fable 5.2. Writing to the cache costs $10 per MTok for the 5-minute duration and $16 for the 1-hour duration. Batch requests are billed at $4 input and $20 output.